Lena, a data engineer, had two annoyances with the MCP servers that supply external tools to Claude Code. The ones from her claude.ai account were available in terminal sessions where she had no use for them. Separately, signing in to another server stalled: after she approved access in the browser, the jump back to her machine never completed.

Claude Code 2.1.63 (February 28, 2026) addressed both. It added an environment variable that opts out of making claude.ai MCP servers available:

```bash
ENABLE_CLAUDEAI_MCP_SERVERS=false claude
```

The release also added a manual fallback for MCP OAuth authentication. The flow normally finishes through an automatic localhost redirect. If that redirect doesn't work, the user can paste the callback URL into Claude Code to complete authentication. Lena set the variable for her terminal sessions and finished the stalled sign-in by pasting the URL.